**The `anthropic-workspace-id` header on Claude Platform on AWS**

`anthropic-workspace-id` is the header that carries the workspace in the Claude Platform on AWS curl example for List Review Cases (`GET /v1/compliance/review/cases`), the beta endpoint that lists Anthropic's compliance review cases. Its value comes from the environment variable `ANTHROPIC_AWS_WORKSPACE_ID`. The examples for the direct Claude API and for Google Cloud (Anthropic managed) do not send this header.

```bash
-H "anthropic-workspace-id: $ANTHROPIC_AWS_WORKSPACE_ID"
```